**Q: After we set spend limits in Claude Enterprise, will I be stuck reviewing every "please raise my limit" request by hand? And can I spot heavy users before they hit the ceiling?**

Manual review isn't the only option. According to Anthropic's August 2026 guide to cost visibility and control in Claude, Claude Enterprise admins can automate the review of spend limit increase requests. They can also identify members who are close to their spend limit and find members whose usage is changing rapidly. These abilities sit alongside hard spend caps, the ceilings on usage that an admin can set for the full organization, for individual users, or for a group.